A platform engineer has already generated a short explanatory note for every chunk of her company's internal wiki and embedded the chunks with those notes. Search improved, and now she wonders whether the same notes can do more work without being generated again.

They can, through Contextual BM25. The Claude Cookbook guide "Enhancing RAG with contextual retrieval" (September 13, 2024) takes the chunk-specific context produced for Contextual Embeddings, where context is added to a chunk before embedding, and applies it to BM25 search as well. The result is a hybrid search that improves retrieval performance further in a Retrieval Augmented Generation (RAG) system for Claude. In the guide's Python notebook, BM25 search runs on the `elasticsearch` library, and having Docker installed and running is an optional requirement that applies only to the BM25 search part.